`webinar:read:past_qa`, `webinar:read:list_past_participants` and `webinar:delete:live_webinar_chat_message` are Zoom webinar OAuth scopes that the Zoom plugin's granular-scopes reference, in Anthropic's knowledge-work-plugins repository, lists in only a base form and an `:admin` form. No `:master` variant is given for any of them. They correspond to the endpoints List Q&As of a past webinar, List webinar participants and Delete a live webinar message.